A logistics routing agent prunes old reasoning with a simple counter: remove the first five thinking blocks. Sometimes the fifth sits directly beside a sixth in the same assistant turn. A second cleanup job strips thinking right before tool results go back.

Both habits conflict with preserved thinking on Claude API models such as Claude Sonnet 5.5. Within a turn, thinking blocks that have no other block between them are checked as a group. Omit the entire run or keep the entire run, so the counter must stop before the fifth block or continue through the sixth.

The second job should skip any turn with an open tool call, meaning a `tool_use` whose round isn't finished. Send that turn's thinking back along with the `tool_result`, so Claude completes the round with the reasoning that led to the call.